How much rewriting does a first-party Claude integration need before it can run through AWS infrastructure on Anthropic's own service? Very little: a request sent with `client.messages.create(...)` keeps its method name and its unprefixed model string, for example `claude-opus-5-6`, and beta calls under `client.beta.sessions.*` carry over too. What changes is the object being constructed. Where the code built `Anthropic()`, it now builds the Claude Platform on AWS client, which in Python is `AnthropicAWS()`. That client needs an AWS region and a workspace ID, and some individual features are exceptions to parity.

```python
from anthropic import AnthropicAWS

client = AnthropicAWS()
```